The guardrail checklist that Anthropic gives for a Claude customer support agent has seven steps, covering both input and output:

1. Reduce hallucination.
2. Cross-check information.
3. Avoid contractual commitments.
4. Mitigate jailbreaks.
5. Avoid mentioning competitors.
6. Increase output consistency.
7. Remove personally identifiable information (PII), unless it is explicitly required and authorized.

These steps strengthen a deployed chatbot against risks associated with misuse, out-of-scope queries and inappropriate responses.